**Q: After a tool has been superseded, its old definition message is dead weight, right? I'd like to shorten or delete it.**

Leave it alone. On the Claude API, a tool-definition message sent under the `inline-tools-2026-09-15` beta stays in the history after the tool is replaced or withdrawn. Preserved thinking checks that the conversation before a replayed thinking block is unchanged, and rewording or deleting that `role: "system"` message is an edit like any other. The lasting definition also affects your headers. If it used a dated tool `type` that requires a beta header, every later request of the conversation needs that header, even once the tool is no longer available. Make further changes by appending new messages.